Amara runs a small tutoring business alone and pays for Claude Pro. Curious about how long Anthropic keeps what she types, she has been piecing together an answer from forum comments and a friend's recollection, and the numbers don't agree.

Anthropic publishes this information in three places. Its data retention periods are described in the Anthropic Privacy Center. Further information on data retention and deletion is in Anthropic's Trust Center and in its Privacy Policy, and the Privacy Policy specifies how long data is retained in backend systems.

For a consumer plan such as hers (Claude Free, Pro or Max), one rule is simple: a conversation she deletes leaves her history immediately and is automatically deleted from the back-end within 30 days.